**Support answer: "My recipe app removes old photos from the chat, and the model's reasoning disappears"**

A developer wrote in about a cooking assistant on Claude Sonnet 5.5. Users upload pictures of their fridge, and once a request grows past the app's size cap, the oldest pictures are left out of the history that goes to the Claude API.

The size cap is the cause. Sonnet 5.5 is one of the models with preserved thinking, a group that today consists of Claude Fable 5.2, Claude Mythos 5.2, Claude Fable 5.1, Claude Mythos 5.1, Opus 5.5+, Sonnet 5.5+ and Claude Haiku 5.5. On these models each `thinking` block carries a `signature` that records the conversation leading up to it, and a replayed block is valid only while that conversation still matches. The Prefix checks page lists the models and tells integrations to go append-only.

A photo that was sent in turn 2 and omitted from turn 9's request is content removed after the fact, so the thinking blocks that follow turn 2 no longer match. The same happens when an app injects a reminder for one turn and strips it afterwards, or when it goes back and trims old tool results.

A failed check ends in one of two ways:

- `drop_block`: the reasoning after the point of the edit is lost.
- `error`: the request itself fails.

For the full published explanation, read Breaking change 3 in the guide to migrating to Claude Fable 5.1 from Claude Fable 5. It sets out the three-step check and gives the append-only form of each kind of edit, and it is the place to start if the check is new to you.